**No issue links in Claude Code for Bitbucket, Codeberg, or Gitea remotes**

*I moved my project to Codeberg, and now `owner/repo#123` in Claude's replies isn't clickable anymore. Same terminal as before. Which setting did I lose?*

You didn't lose one. Claude Code decides how to link an issue reference from the host of the repository it identifies through your git remote, and for three hosts it creates no link: bitbucket.org, codeberg.org, and gitea.com. With a remote on any of them, `owner/repo#123` stays plain text even though the format is correct and your terminal supports hyperlinks.

By contrast, a remote on github.com or a GitHub Enterprise host gets `https://<host>/owner/repo/issues/123`, and a remote on gitlab.com gets `https://gitlab.com/owner/repo/-/issues/123`. On Codeberg you'll need to open the issue in your browser yourself.